**Tried `"rubric": my_string` in a Managed Agents outcome event and a colleague says that's the wrong shape. Who's right?**

Your colleague. In Claude Managed Agents, the `rubric` field of a `user.define_outcome` event is an object with `"type": "text"`, and your string goes under its `content` key. The event also carries a `description` that states the task, plus an optional `max_iterations` (default 3, maximum 20) that limits the rounds of grading and revision. With the Python SDK:

```python
client.beta.sessions.events.send(
    session_id=session.id,
    events=[
        {
            "type": "user.define_outcome",
            "description": "Write a competitor-pricing report as report.md",
            "rubric": {"type": "text", "content": STARTER_RUBRIC},
            "max_iterations": 5,
        }
    ],
)
```

Here `STARTER_RUBRIC` is the Python string holding your criteria. This event replaces `user.message` as the kickoff, so don't send both.